Some applications shorten an old user message or reword the system prompt before resending a conversation. Claude Sonnet 5.5 might accept such a request, which makes the habit easy to overlook until a migration. If the resent history includes a thinking block and the messages, tools, or system prompt before it differ, Claude Sonnet 5.6 rejects the Messages API request by default. Auditing the code for edits to earlier turns ahead of the switch helps avoid the result, a 400 error worded "bound to a different conversation."